**Policy status in WSL (Claude Desktop)**

The policy status check in WSL is a question that Claude Desktop puts to Claude Code in a Code session running in WSL (Windows Subsystem for Linux). Claude Desktop asks whether Claude Code applies the organization's policy values in that session, since Claude Code's own managed settings can replace the Claude Desktop policy. The check requires Claude Desktop 18.19841.0 or later. It is separate from the check for sessions that run on the device itself and from the check for sessions over SSH.